**Q: What does "reranking" mean in a RAG pipeline for Claude?**

Reranking is a two-stage approach to retrieval in Retrieval Augmented Generation (RAG), the technique that lets Claude draw on your documents when responding. The Claude Cookbook guide "Enhancing RAG with contextual retrieval" (September 13, 2024) describes the stages this way:

1. **Broad retrieval.** Cast a wide net by fetching more candidates than you need, for example 100 chunks.
2. **Precise selection.** Pass those candidates to a specialized reranking model, which scores them so that you keep only the top-k most relevant, where k is the number of results you want.

The first stage gathers a candidate set, and the second stage decides which of its chunks are returned.